**Generating a campaign brief in Claude Cowork**

A marketer planning a campaign needs to set out what it aims to achieve, who it targets, what it says, which channels it uses, when content goes out, and how success is measured. Claude Cowork can produce a complete brief with those parts (objectives, audience, messaging, channel strategy, content calendar, success metrics) through the Marketing plugin. The skill that does this is called `/campaign-plan`.